**Four design areas to cover in a system prompt for web interfaces**

Typography, color and theme, motion, and backgrounds are the four areas where Anthropic suggests directing Claude's attention when the goal is a front end with character. The suggested wording also tells Claude plainly that its outputs drift toward the generic and "on distribution," and asks for creative work instead. This matters for Claude Opus 4.5 and Claude Opus 4.6, since models left unguided can settle on stock patterns. Anthropic packages these instructions as a ready-made system prompt snippet enclosed in `<frontend_aesthetics>` tags.